**Q: Does `relay authenticated` mean my TLS certificate was validated? I'm reading logs from a Claude Enterprise MCP tunnel on Docker Compose.**

It doesn't. That line in the `tunnel-client` log shows that Anthropic accepted your connect token, and it should list the names of your routes, such as `docs` and `search`. You can find it with:

```bash
docker compose logs tunnel-client | grep -E "relay authenticated|at capacity"
```

The line is no proof that the tunnel domain or the proxy's server certificate is correct. Only a real tool call through the tunnel proves those two. Have a member connect the connector in claude.ai and ask Claude to use one of its tools.